Halfway through a long document-sorting job in Claude Cowork, an operations manager named Rafael saw his conversation get condensed, even though he believed his model had a million tokens of room. He was using Claude Sonnet 5 on a Max plan. In Claude Cowork on paid plans (Pro, Max, Ultra, Team, Enterprise), Claude Sonnet 5 does have a 1M token context window, the capacity a model has for a conversation's content, but it automatically compacts the conversation at 500K tokens. What Rafael saw was expected. The other models with a 1M token window in Claude Cowork are Claude Fable 5.2, Claude Fable 5.1, Claude Fable 5, Claude Opus 5.5, Claude Opus 5, Claude Opus 4.8, Claude Opus 4.7 and Claude Sonnet 5.5. Among them, the 500K compaction note is listed only for Claude Sonnet 5.